# Keep or drop old messages after threshold compaction?

Threshold compaction (beta, header `compact-2026-01-12`, edit type `compact_20260112`) makes the Claude Messages API summarize older context at a token threshold and return the summary in a `compaction` block. That block must be included in subsequent requests. What remains open is how to treat the messages that came before it. Because the API ignores all content blocks ahead of a `compaction` block, two approaches exist.

**Option A: keep everything.** Append the whole response content to your message list and go on. The API removes the compacted content for you.

**Option B: trim the list.** Delete the compacted messages yourself and send only the `compaction` block and what follows it.

Two questions decide whether Option B is available.

*Does the application use async tools?* A tool call can still be running at the point where the `compaction` block appears. For that reason Option A is the only one that is always safe with async tools, and messages should not be dropped without considering calls still in progress.

*Does the block actually hold a summary?* When none was generated, `content` is `null`. The API skips such a block and nothing has been compacted. The original messages are still needed in that situation, so keep them.

Option A looks like this in the Python SDK:

```python
messages.append({"role": "assistant", "content": response.content})
messages.append({"role": "user", "content": "Now add error handling"})

response = client.beta.messages.create(
    betas=["compact-2026-01-12"],
    model="claude-opus-5-6",
    max_tokens=16000,
    messages=messages,
    context_management={"edits": [{"type": "compact_20260112"}]},
)
```

This code deletes nothing, so it handles both the async-tool case and the `null` summary case without extra branches.